**Q: Reviewing a teammate's eval for our Claude app. The prompt says "list at least 3 risks" and the scoring code fails anything with exactly 3. Nitpick or real bug?**

Real bug. The grader, meaning the function that scores each output, has to reward what the prompt asks for. When the prompt says "at least X" and the grader passes only strictly more than X, a model that follows instructions gets penalised. Another common form of this drift is a prompt that asks for an explanation while the grader checks only the final number. Put the prompt and the grading code side by side and confirm that they describe the same success condition.